When a Zoom integration could involve more than one Zoom product, the intent has to be matched to the right product, and every use-case has to link to the correct chain of product skills. In the partner-built Zoom plugin for Claude, found in Anthropic's knowledge-work-plugins repository, confirming those links is part of the first step of the General Skill 5-Minute Preflight Runbook. The routing hub that handles this cross-product intent selection is the skill named `general`.